# Who controls Claude Code artifacts in an organization

An artifact is a live, interactive web page that Claude Code publishes from a session to a private URL on claude.ai. Artifact content is stored on infrastructure that Anthropic operates, and on Team and Enterprise plans the organization-wide rules for the feature are set on claude.ai as well.

Those rules belong to the organization's Owners, who manage artifacts in the claude.ai admin settings at `claude.ai/admin-settings/artifacts`. Pro, Max, and Ultra plans also include artifacts, but no admin management applies to them.

## The organization-wide switch

The broadest control is the **Artifacts** toggle, found under **Organization settings > Artifacts**. It enables or disables the feature for the whole organization at once. On Team and Enterprise plans artifacts start out on, so an Owner usually visits this toggle to turn them off. Organizations that use customer-managed encryption keys (CMEK) are the exception: artifacts are off by default there and become available once an Owner turns them on.

## Narrowing access by role

Enterprise plans with role-based access control have a second, finer control that limits artifacts to particular roles. An Owner opens **Organization settings > Roles**, edits a role, and sets its **Artifacts** permission. The role permission is an addition to the organization-wide toggle.

| Goal | Plans | Location in claude.ai |
| :- | :- | :- |
| Turn artifacts on or off for everyone | Team, Enterprise | **Organization settings > Artifacts** |
| Scope artifacts to specific roles | Enterprise with role-based access control | **Organization settings > Roles** |

Consider a company that wants its engineering role to publish dashboards from Claude Code while other roles go without the feature. On an Enterprise plan with role-based access control it can express that through the **Artifacts** permission on each role.